After moving his product research into a newer workspace, a marketing analyst named Tomás sees two entries in Claude that cover the same work. The older one looks like a leftover copy, and he is about to remove it.

He should leave it alone. When someone upgrades a Claude project, the original project needs to be kept. Deleting the original permanently deletes its chats, and those chats vanish from the new project as well, so the upgraded project is no backup for them. Deletion in Claude cannot be reversed, which means a deleted project's chats, files and instructions cannot be restored. Tomás therefore keeps the original classic project and does not choose "Delete" from its three-dot ("...") menu, even though the upgraded project is where he now works.